A pull request that Claude opens from a channel or a DM through Claude Tag shows Claude as its author, not one of the people on the team. This happens because Claude Tag does its GitHub work under an identity that belongs to Claude itself. That identity is an app installed on the GitHub account, and its name is the Claude GitHub App.